Device Authorization, also called the Device Flow, is the Zoom OAuth flow for devices without browsers, and the zoom-oauth skill gives Meeting SDK apps as an example. The skill, part of the partner-built Zoom plugin in anthropics/knowledge-work-plugins, lists one prerequisite specific to this flow: the "Use App on Device" setting must be enabled, and it is found under Features > Embed > Enable Meeting SDK.